# Questions and answers: getting a better result from Claude Code

**The answer was weak. Will a subagent be smarter?**
No. A subagent, the helper that Claude delegates work to, is by default the same model as your main session or a smaller one. It offers parallelism or a fresh pair of eyes. The main control for how long Claude thinks is effort, changed with `/effort`. On most plans and providers the default Opus runs at `medium`, enough for everyday feature work with a clear scope.

**When does Claude delegate by itself?**
It can pass broad codebase searches to the built-in Explore agent and fork side tasks while fork mode is on, which is the default. Subagents it starts run in the background by default, leaving the main conversation free. If Claude did the work directly and you wanted a subagent, request one in your prompt.

**Is delegation free?**
Every subagent sends its own requests, counted against the same usage as the main conversation. A fresh one may also be slower than working in place, because it has to gather context you already had.

**How do I see what subagents used?**
Run `/usage`. On Pro, Max, Ultra, Team, and Enterprise it breaks usage down by subagent, skill, plugin, and MCP server, and it flags long context or frequent prompt cache misses once either passes 10% of your usage.

**Can I get a reviewer that cannot change my code?**
Yes. Create `.claude/agents/reviewer.md` with this frontmatter, followed by its instructions:

```markdown
---
name: reviewer
description: Reviews changed files against the spec they were built from. Use after implementing a feature, before opening the PR.
tools: Read, Grep, Glob
---
```

Claude Code enforces the read-only limit. Prompt `have the reviewer compare the rate limiter against SPEC.md`, and Claude can fix the gaps that come back to your session.